**We're thinking of switching the Compliance API off for a month. What would we be able to get back afterward, and what's gone for good?**

Access Transparency events survive. Anthropic continues recording them while the Compliance API is off, so the `anthropic_access` events that mark someone at Anthropic viewing your data become readable in the Activity Feed as soon as you turn the API on again. You just can't read them during the month it's off.

Everything else is the real cost. Your organization's other activity isn't recorded at all while the Compliance API is off, and turning it back on doesn't recover it. You would have a permanent month-long gap for that activity.